**I just installed the iMessage plugin for Claude Code. Is it true I have to change a macOS setting before it works, and what comes after that?**

Yes, a system permission comes first. Open macOS System Settings and grant your terminal Full Disk Access. Next, run the plugin's guided setup:

```
/imessage:configure
```

Once the plugin is configured, send yourself an iMessage, and you can start chatting with Claude through Messages.app. If you want to control who else can message the assistant, that is handled by a different command, `/imessage:access`, which manages pairing, allowlists and policy.